**Q: I want to measure whether my Claude prompt is actually any good instead of eyeballing a few replies. Where do I begin?**

Begin with two things, in this order: an initial prompt, and test data to run through it. The Claude Academy course "Claude with Google Cloud's Vertex AI" builds its custom prompt evaluation workflow this way. You write a solid first version of the prompt, then produce a set of test inputs so you can see how well that prompt performs. In the course's example, the first prompt asks Claude to solve an AWS coding task, and the test data is a list of such tasks, like "Create a Python function to extract the AWS account ID from an ARN". The saved test cases are then used in the later evaluation steps.